**I have two questions: one about how to submit my change to the Zoom plugin, and one about Zoom itself. Do both go in GitHub issues?**

The contributing guide for the partner-built Zoom plugin in anthropics/knowledge-work-plugins points them to different places. For the question about contributing, open a GitHub issue, and check existing issues before you create a new one. For the Zoom-specific question, the guide sends you to the Zoom Developer Forum at https://devforum.zoom.us/. The forum is also where the guide invites feedback and improvement requests for the Zoom Developer Platform Agent Skills, the set of skills that the guide covers.